**Q: I remember that Claude Code refuses `--system-prompt` together with `--system-prompt-file`. Still true?**

Only on versions before v2.1.283. On those releases, passing `--system-prompt` with `--system-prompt-file`, or `--append-system-prompt` with `--append-system-prompt-file`, made `claude` exit with code 1 instead of starting the session, and the error message named the pair you had combined. Since v2.1.283, those two pairs combine instead of conflicting.

The change doesn't extend to the subagent flags. Passing `--append-subagent-system-prompt` with `--append-subagent-system-prompt-file` still makes Claude Code exit with code 1. If you see a conflict message that names one of the first two pairs, you are on a version older than v2.1.283, where you need to keep just one form of the flag.